Borders is a plugin listed in the Claude marketplace on claude.com, at the address https://claude.com/marketplace/plugins/borders. The listing credits its maker with the line "Made by system operator" and shows the label "Anthropic verified" beside the plugin's name. Its subject is travel waits at borders and airports.